"The SDK runs on Java 8, so the MCP part does too," reads a line in the design document for a marina's berth-booking assistant. The backend is on an older JDK, and the architect reviewing the plan wants that sentence verified before anyone estimates the work.

The inference does not hold automatically. Java 8 or later is the requirement of the core Anthropic Java SDK, the `anthropic-java` artifact. The client-side MCP helpers live in a separate add-on, `anthropic-java-mcp`, and the Java version it requires is stated separately, in Anthropic's Client-side MCP helpers documentation. The team should compare that figure with the JDK on its servers before adding the second line below:

```kotlin
implementation("com.anthropic:anthropic-java:3.27.0")
implementation("com.anthropic:anthropic-java-mcp:3.27.0")
```

If the JDK qualifies, the add-on goes in alongside `anthropic-java`, with both artifacts at the same version.